**`transform_schema()` in brief**

`transform_schema()`, part of the Python `anthropic` package, moves constraints that the Claude API doesn't support into field descriptions, for use with structured outputs (responses that follow a JSON schema). It accepts a JSON schema and also a Pydantic model. No request is made: where `client.messages.parse()` sends the schema, this function returns the transformed version, which you may edit first.

```python
from anthropic import transform_schema

schema = transform_schema(original_schema)
output_config = {"format": {"type": "json_schema", "schema": schema}}
```